**Can one Claude API request reach resources in two workspaces? And what decides where it runs?**

It can't. Every Claude API request runs in exactly one workspace and can access only that workspace's resources. Organization-level requests, such as Admin API calls, are the exception.

The type and scope of the Developer API key determine the workspace. A key scoped to a workspace stays within it, while with a key scoped to the organization you send a workspace ID header on each request to choose.

Those key types don't apply on two cloud platforms, where the request itself names the workspace. Claude Platform on AWS takes it in the `anthropic-workspace-id` header, and Claude Models on Google Cloud (Anthropic managed) takes it in the base URL.